**Worked example: the life of a Claude Tag artifact**

Priya asks Claude, in a thread of the private Slack channel `#release-planning`, for a status page for the upcoming release.

**Publishing.** The Claude Tag session publishes an artifact, a web page hosted on claude.ai, and posts its link in the thread. Everyone with access to `#release-planning` can open it. Had the channel been public, the whole workspace could. When the thread's sandbox is later released, the page stays up.

**A change.** Tomás spots an outdated date. He has two routes: ask Claude in the Slack thread, or send Claude a comment on the page. He can post in the channel, and anyone who can post there can send such a comment, so he comments on the page.

**An outsider.** Dana, who isn't in the channel and hasn't received a share, gets the link from a colleague. She can't see the page. Because she is signed in to the organization, she selects **Request access**. Priya is a member of the source channel and has a Claude account in the organization, so she can handle the request. She finds it under the page's **Share** button, where she can approve or decline.

**A guest joins.** The channel is set to **Channel only**, and a contractor is added as a Slack guest. Priya asks for a second page covering the rollout plan. Claude doesn't publish it, because Claude Tag publishes no artifacts in a **Channel only** channel while a Slack guest is in it.